# How to find and add the Claude Science plugins

Claude Science (beta) works inside Claude through plugins that you add. These steps apply in the Claude desktop app and on claude.ai.

1. **Confirm your plan.** A paid Claude plan is required. On Team or Enterprise, ask an Owner whether Claude Science is on for your organization; during the beta, some of these organizations don't have access yet.
2. **Check the account.** Make sure you're signed in to the account that you want to use.
3. **Reload.** If the Claude Science plugin doesn't appear, reload the page. In the Claude desktop app, the command is **View > Reload**. Run it as well after turning on Claude Science in a browser.
4. **Go to the setting directly.** On a Pro, Max, or Ultra plan, open [claude.ai/science](https://claude.ai/science). In the Claude desktop app, you can instead use **Settings > Capabilities > Claude Science**.
5. **Add the plugins and read any message.** What Claude shows decides the next move:
   - When the setup window doesn't open, or a notice says that Claude Science couldn't be turned on, reload the page and try again.
   - For "Claude Science needs to be set up first", reload the page, then add it at claude.ai/science.
   - For "Some plugins couldn't be added", visit claude.ai/science and check which plugins are on.
   - For "A plugin can't currently be added here", open Claude on your computer.